**A Germany-hosted platform for projects, tasks, and documentation**

Keeping a team's projects, tasks, and documentation together in a single place is the stated purpose of one work management platform listed in the Claude marketplace. Its listing says that hosting is in Germany and names simplicity as what the product is built on. That platform is MeisterTask, which the same listing calls "the work management platform transforming how teams get work done."